**Q: I'm working through the Claude Cookbook guide "Content policy enforcement with Claude". Some rules depend on where an ad runs, like a specific US state. Does Claude read that off the image?**

No. Where an ad runs is a fact about the placement, and your platform already knows it before review starts. The guide (published August 13, 2026) keeps such facts in a small context schema, which for its fictional ad-creative example is `data/ad_creatives/context.json`. That schema has four fields:

- `country`: string
- `state`: string or null
- `channel`: `display`, `social`, `video` or `email`
- `advertiser_tier`: `managed` or `self_serve`

Your Python code passes these values in when it asks the rule engine for a verdict, and nothing is ever extracted for them. All data in the example is synthetic.